# Questions members ask about unavailable features

These answers hold for a Claude Enterprise organization with the HIPAA configuration applied, which puts Claude Code (local mode) and Cowork (local mode) under its Business Associate Agreement (BAA). Local mode refers to sessions on your own computer. "Not available" means that the feature is off and no setting turns it on.

**Why won't Claude retrieve the URL I pasted?**
Web fetch is not available, and neither is the built-in browser in Cowork and the Code tab. You can still view a local development server in the Code tab's Preview pane.

**Can Claude see or operate my screen?**
No. Computer use, screenshot capture into Cowork and Record a skill in Cowork (where Claude watches the screen) are all unavailable. Developer mode in Claude Desktop is off as well.

**How do I make a skill, then?**
An Owner must turn on **Skills** and **User-created skills** in the "Policy" tab of **Organization settings > Plugins & skills**. That tab also holds skill sharing, for one member or the whole organization, and **Share with groups**. Neither creating nor sharing skills is covered, so keep protected health information (PHI) out.

**Can I send a colleague an artifact link or my transcript?**
Publishing and sharing artifacts, including public links, is unavailable, as is transcript export from Claude Desktop. The same goes for uploading files from a Claude Code session to your Claude account, for feedback, bug reports, ratings and surveys, and for crash and error reports to third-party tools.

**What about other Claude products?**
Claude Tag, which works in Slack, is not available. Claude Design (claude.ai/design) and Claude Science (beta) can be turned on by an Owner in Organization settings, but the BAA covers neither.